**List Session Thread Events (Managed Agents API, Amazon Bedrock, beta)**

List Session Thread Events is an endpoint of the beta Managed Agents API for Amazon Bedrock that lists the events of one session thread. It is a `GET` request whose path holds `session_id` and `thread_id` and ends in `/events`:

```
GET /anthropic/v1/sessions/{session_id}/threads/{thread_id}/events
```

Among the listed events, the result of a built-in tool call can be a `user.tool_result` event or an `agent.tool_result` event, so a client should handle both.